# Decision guide: should a Claude Managed Agents agent keep its web tools?

Two objects decide whether an agent in Claude Managed Agents (beta) can use the web. One is the agent, which defines the model, system prompt and tools. The other is the environment, which defines the sandbox where the agent runs.

**Does the task use the web at all?** The tool type `agent_toolset_20260401` switches on the prebuilt agent tools: bash, file operations, web search and more. Give an agent only the tools its work requires. For a job such as writing and running a short script, turn off the two web tools in the toolset's `configs` list. In Python:

```python
tools=[
    {
        "type": "agent_toolset_20260401",
        "configs": [
            {"name": "web_search", "enabled": False},
            {"name": "web_fetch", "enabled": False},
        ],
    },
]
```

**Does the task only need packages?** That is a networking setting on the environment. With `limited` networking and `allow_package_managers` set to true, code inside the sandbox can reach public package registries and code hosts, and the web tools can stay off.

**Does the task need search results or web pages?** Leave the web tools enabled, then look at the environment. Web search and web fetch run outside the sandbox, yet under `limited` networking the `allowed_hosts` list governs them too. When that list names no hosts, both tools come back with no pages and no search results, so add every host the agent needs. The Java and PHP SDKs spell the list `allowedHosts`, and the C# and Go SDKs spell it `AllowedHosts`.

| Task needs | Web tools on the agent | `limited` networking setting |
| --- | --- | --- |
| No web use | Disabled | No hosts needed for these tools |
| Public packages | Disabled | `allow_package_managers` true |
| Search or fetch | Enabled | Hosts listed in `allowed_hosts` |